The ordering system of a coffee roastery is down for maintenance tonight, and the developer wants the blend-planning agent to run once without connecting to it. Sending an empty server list produced a 400 error.

In Claude Managed Agents (beta), clearing `mcp_servers` through an `agent_with_overrides` object fails while the session's effective `tools` still has an `mcp_toolset` entry referencing one of the agent's MCP servers. The fix is to override `tools` in the same request so those entries are gone, and then clear `mcp_servers`.

```python
session = client.beta.sessions.create(
    agent={
        "type": "agent_with_overrides",
        "id": agent.id,
        "tools": tools_without_mcp,
        "mcp_servers": [],
    },
    environment_id=environment.id,
)
```

Here `tools_without_mcp` is the application's own Python list. It must name every tool to keep, because overrides replace and don't merge. Emptying `tools` altogether returns a 400 error if effective `skills` is non-empty, since skills require the `read` tool.